**`allowed_invite_domains` never shows pass or fail in our Security posture data. Bug?**

No, that is the expected behavior. `allowed_invite_domains` is an information-only control, one of three kinds in claude.ai Security posture alongside automatic and manual controls. Information-only controls have no recommended value, which leaves nothing to measure the setting against. Security posture reports the control but does not rate it.

Its result is Descriptive (`descriptive`), meaning not rated. Adding an attestation, a person's recorded statement about a control, doesn't turn it into a pass or a fail either, since Descriptive stays unrated even when attested. A dashboard built on the Compliance API should treat this control as reported information and not expect `passed` or `failed` from it.